# The field info file in the anthropics/skills pdf skill

Before Claude fills a PDF form that has fillable fields, the pdf skill in Anthropic's anthropics/skills repository has it build an inventory of those fields. The command `python scripts/extract_form_field_info.py <input.pdf> <field_info.json>` writes that inventory as a JSON list. The general shape of an entry is as follows:

```
{
  "field_id": (unique ID for the field),
  "page": (page number, 1-based),
  "rect": ([left, bottom, right, top] bounding box in PDF coordinates, y=0 is the bottom of the page),
  "type": ("text", "checkbox", "radio_group", or "choice"),
}
```

The `rect` value locates the field on its page. Its four numbers run left, bottom, right, top, and the vertical axis starts at the bottom edge. Since Claude identifies each field's purpose by examining page images, the skill reminds it to convert these PDF coordinates into image coordinates.

Three of the four types bring extra properties. A checkbox lists a `checked_value` and an `unchecked_value`, the values that check and uncheck it. A radio group lists `radio_options`, and each option holds a `value` together with the `rect` of its own radio button. A multiple choice field, whose type is "choice", lists `choice_options`, and each of those pairs a `value` with the display `text` of the option.

These properties supply the values for `field_values.json`, the file in which Claude later records what to enter. To check a checkbox, Claude sets the entry's `value` to that field's `checked_value`, which is "/On" in the skill's example. To set a radio button group, it uses one of the `value` entries from that group's `radio_options`.